Which models report a full context window? The maintainer of an oral-history indexing tool asks this while moving from a Claude model earlier than 4.5 to `claude-opus-5-6`. The tool sends very long interview transcripts and has a branch for answers that run out of room.

The signal is the Claude Messages API stop reason `model_context_window_exceeded`, which means Claude stopped because it reached the model's context window limit. Availability depends on the model generation:

- On Claude 4.5 and later models, the API can return the value without a beta header.
- On earlier models, the request must add the beta header `model-context-window-exceeded-2025-08-26` to enable it.

During the migration, requests to the older model carry that header, and requests to `claude-opus-5-6` do not need it. In both cases the tool checks `stop_reason` and treats a response with this value as truncated.